Finance teams that want to keep an eye on upcoming payments, balances and budgets can do that monitoring inside Claude. They can manage suppliers and purchase orders there as well. Both sets of tasks are available through the Payhawk plugin, the Claude marketplace listing that brings Payhawk's spend management into Claude and requires an active Payhawk account.